Multiplying gross revenue by a federal tax bracket rate, 22% for instance, uses the wrong base for a tax estimate. The rate belongs on net profit (what remains of revenue once expenses are taken out), reduced further by the deduction for self-employment tax. This correction comes from the gotchas file of tax-season-organizer, a skill in Anthropic's small-business plugin, which calls an estimate built on gross revenue "wildly wrong."